**The `/roles` endpoint**

`/roles` is the collection path of the Roles tag in the Zoom Accounts API. A `GET` on it lists roles, and that operation's ID is simply `roles`. A `POST` on it creates a role, under the operation ID `createRole`.

```http
GET /roles
POST /roles
```

Both calls go to the base URL `https://api.zoom.us/v2` and appear in the Accounts reference file of the Zoom plugin's rest-api skill, in Anthropic's knowledge-work-plugins repository.